Live output and a complete record of events come from two different requests in Claude Managed Agents. Real-time output arrives primarily over an SSE stream that never replays what a client missed, so the stream alone leaves gaps after a drop. A client closes them by opening `GET /v1/sessions/{id}/events/stream`, then fetching `GET /v1/sessions/{id}/events`, and removing duplicates by event ID before doing anything else. The same sequence applies to the first connection as well as to each reconnection.